An appliance repair assistant reads PDF manuals from links that technicians paste in. Late in a conversation already full of photos and manuals, a new manual fails to load with `content_too_large`.

The web fetch tool in the Claude Messages API returns this code in two situations. The first is a fetched PDF that would push the request past the PDF page or size limits. PDFs and images already in the conversation count toward those limits, so removing earlier ones can let the fetch succeed. Lowering `max_content_tokens` does not help, because that limit applies to text and not to binary content such as PDFs.

The second situation involves content other than text, HTML or PDF, such as a ZIP file, that the API estimates won't fit in the remaining context window. That check doesn't apply to fetches made through dynamic filtering, where Claude runs code to filter fetched content.